# Which Compliance API endpoint fits an Artifact task?

Anthropic's Compliance API groups four Artifact endpoints under `/v1/compliance/apps/code/artifacts`: List Code Artifacts, Download Code Artifact Version Content, Download Code Artifact Content and Delete Code Artifact. An Artifact here is a page, site or document made in a Claude product. The choice among the four follows from the question being asked.

**Which Artifacts exist?** Call List Code Artifacts, `GET /v1/compliance/apps/code/artifacts`. The results are the Artifacts that organizations under the parent organization own.

**What does one particular version contain?** Call Download Code Artifact Version Content, which needs both an Artifact ID and a version ID:

```
GET /v1/compliance/apps/code/artifacts/{artifact_id}/versions/{version_id}
```

That version's content arrives as the response body. It is streamed in chunks, and the response has no `Content-Length` header.

**What does the Artifact contain now?** Call Download Code Artifact Content, `GET /v1/compliance/apps/code/artifacts/{artifact_id}/content`, whose path has no version ID.

**Should the Artifact be removed for good?** Call Delete Code Artifact:

```
DELETE /v1/compliance/apps/code/artifacts/{artifact_id}
```

This is the destructive choice among the four. It permanently deletes the Code Artifact together with all its versions, and there is no way to undo it. Anyone who wants a copy of a version should therefore download that version before sending the DELETE request.